**Why workflow runs stay open after you halt the agent**

A developer who halts an agent mid-turn in Claude Managed Agents, a beta feature, will find that its workflow runs are still open. These runs are server-side executions of agent-written programs that coordinate other agents. Some may have paused and others may still be working, and the run events can't be relied on to tell the two apart. This is the defined behavior of `user.interrupt` when it targets the primary thread, either by omitting `session_thread_id` or by passing that thread's ID. The event's effect is on the agent's turn, and no run is ended by it.